**Pay-as-you-go vs. provisioned throughput for Claude on Google Cloud: does either one lock me into an endpoint type?**

Pay-as-you-go doesn't. Claude Models on Google Cloud (Google managed) has three endpoint types, global (`"global"`), multi-region (`"us"` or `"eu"`) and regional (such as `"us-east5"`), and each of them accepts pay-as-you-go traffic.

Provisioned throughput has to be checked for the model you want. Go to "Anthropic's Claude on Google Cloud models" in Google Cloud's documentation, open the page for your model, and see which endpoint types offer it.

Model support is a separate limit on your choice: regional endpoints serve only Claude Sonnet 4.6 and earlier models, so newer models use global or multi-region endpoints.